Fewer hallucinations and more reliable answers are the benefits Anthropic claims for one short addition to a prompt. A request to find trends in financial data, for instance, can end with "If the data is insufficient to draw conclusions, say so rather than speculating." The model then has a stated alternative to guessing. Anthropic's heading for this core technique in "Best practices for prompt engineering for 2026" is "Give permission to Claude to express uncertainty."